A developer of a travel-planning assistant wants to show travelers their past chats. Since she already registers each traveler with Anthropic, she wonders whether the chat history sits in that record and could replace her own database table.

It does not. The record is a Claude Platform user profile, which lets Anthropic tell one end customer's requests apart from others', and it holds no conversation content. A profile contains two kinds of information. The first is whatever she sends about the end customer, such as a name or metadata. The second is any program status or enforcement status that Anthropic sets.

If she creates a profile by sending `{}` to `POST /v1/user_profiles`, she has supplied no details about the traveler at all. Her chat history feature still needs her own storage, because the profile isn't where conversations are found.